A privacy practice profile can end up contradicting itself after an edit. It might say "no EU nexus" and still have standard contractual clauses (SCCs) in the default template, or declare "processor only" with controller playbook positions left active. In the privacy-legal plugin of Anthropic's claude-for-legal repository, Claude is instructed to point out such tension whenever a change would create it. That instruction is among the guardrails of the `/privacy-legal:customize` skill.